**Building internal apps by chat in Major**

Major, a platform listed on the Claude Marketplace and powered by Claude, lets users create internal apps through chat. The listing gives three examples of what can be made this way: trackers, portals and approval flows. It also says that users can do this "without waiting on engineering". The heading for this capability in Major's listing is "Build the tools your team needs".